The saas-msa-review skill belongs to the commercial-legal (Commercial Counsel) plugin in Anthropic's claude-for-legal GitHub repository and reviews SaaS subscription agreements. It handles limitation of liability as a four-step decision procedure, not as one item checked against the team's playbook. Its stated premise is "The cap amount is the least important part of the cap." The steps cover direct versus indirect or consequential damages, the cap base (which fees the cap is calculated from), the interaction between the cap and its carveouts, and the team's playbook position on each of those dimensions.